A support lead named Tomás pastes a link to a partner's changelog into a Slack thread and asks Claude Tag to read the whole page. Claude replies with "blocked by the network egress proxy." The admin had already allowed the host with a domain entry, and it made no difference.

The channel runs in an Anthropic-hosted environment, the sandboxed compute configuration for its sessions. There, pages that Claude opens with its built-in fetch tool follow the environment's network access setting. That message comes from the fetch tool, and a domain entry doesn't clear it.

Tomás needs Claude to open and read pages rather than answer from search results, so the admin gives the channel an environment that allows the hosts serving those pages. The admin sets it on the channel's page under **Advanced > Sessions > Environment**. Tomás then retries in a new thread, because environment changes reach new threads.